An account manager notices that the brand Claude just registered is a different company with a similar name, and he wants the entry gone. In the QuickDesign CLI (`@quickdesign/cli`), there is no `spy remove` command yet, so until it ships a misadded entry in the Spy Brands competitor ad library needs manual cleanup.

The brand's UUID comes from the earlier `quickdesign spy add` output. It goes into this SQL, which deletes the brand's ads and then the brand row:

```sql
DELETE FROM spy_brand_ads WHERE brand_id = '<uuid>'; DELETE FROM spy_brands WHERE id = '<uuid>';
```

The QuickDesign skill has Claude send this SQL to the user rather than execute it, because the project's CLAUDE.md forbids agents from touching the live database. The account manager runs it himself in Supabase Studio's SQL Editor.